**Are the `mcp-client-*` headers a requirement everywhere I use an MCP tunnel?**

*My teammate says those headers are listed for both Managed Agents and Messages. Is that right?*

Your teammate is overstating it. For MCP tunnels on Claude Platform, the research preview that links a workspace to private Model Context Protocol (MCP) servers, the required `mcp-client-*` beta headers are listed for one API only: the Messages API. A Messages request needs `mcp-client-2026-11-21`, `mcp-client-2026-09-15` or `mcp-client-2025-11-20`.

Claude Managed Agents also supports tunnels, but it isn't listed against those headers. In the Claude Console, you connect an agent by creating a session, selecting the tunnel under **MCP servers**, and entering the **Subdomain** and **Path**. The Tunnels API has its own beta, `mcp-tunnels-2026-06-22`.